Between deliveries, Kofi, who runs a catering company, checks on this week's pay. Three odd items have turned up in the hours, and he would happily clear them all with a single tap.

The payroll-prep skill in Anthropic's Small Business plugin tells Claude not to batch the review of flags, the anomalies it finds while preparing a run. This is the prompt it marks as bad:

```
3 anomalies found. Review and confirm to proceed.
```

Claude is told to ask three separate questions, each naming the person, the day and the dollars, with answers taken one at a time and recorded. The skill explains that a bundled prompt such as "Three flags, all look minor, proceed?" gets a yes. A flag raised on its own gets a real answer, because the owner is thinking about one person at a time.